A sample command pasted unchanged is about to push to a registry that doesn't belong to the catering company whose menu server is being linked to Claude. The developer is adding a forward proxy's certificate authority (CA) to an image for an MCP tunnel in Claude Enterprise:

```bash
docker build --platform linux/amd64 --build-arg IMAGE=us-docker.pkg.dev/anthropic-public-registry/images/tunnel-client@<client-digest> \
  -t registry.example.corp/tunnel-client:<chart-version>-1 . &&
  docker push registry.example.corp/tunnel-client:<chart-version>-1
```

Several values are stand-ins. `linux/amd64` becomes the platform of the nodes or host that will run the tunnel. `registry.example.corp` becomes the company's own registry, in both the `-t` flag and the push. `<chart-version>-1` is a tag of the developer's choosing, and every build gets a new one. `<client-digest>` is the digest verified earlier. The `tunnel-gateway` build takes the same replacements, with `<gateway-digest>`, and only the commands for images that the install needs should be run.